**If my Anthropic federation rule says 600 seconds, do I need a timer that re-authenticates our SPIRE workload every ten minutes?**

No timer is needed, because the Anthropic SDK refreshes the access token automatically before it expires. It helps to keep the two tokens apart. The JWT-SVID is the signed identity token that SPIRE issues and your workload presents to Anthropic's token exchange. The Anthropic access token is what the exchange returns for calling the Claude API.

```json
"token_lifetime_seconds": 600
```

That field on the federation rule sets the lifetime of the access token only. It has no effect on how long the JWT-SVID lives, which is configured in SPIRE (for example, with `default_jwt_svid_ttl`).